A profile may show that Claude spends far more output on thinking than on the reply. Time can be recovered there, though directly at the expense of capability. The milder route on the Claude API is lowering effort, message by message if some turns are easy and others hard. The steepest route is no thinking at all. Whichever is tried, check its effect on both the typical wait and the slow tail.